Before anyone writes a Skill for Claude, an organization decides which workflows deserve one. It looks for tasks that recur, tasks prone to errors, and tasks that need specialized knowledge, then ties them to roles and picks the candidates. That work is planning, the first stage of Agent Skills lifecycle management, whose full order is plan, create and review, test, deploy, monitor, and finally iterate or deprecate.